`bundles.targets.delete` in the Python SDK detaches a Claude Tag Bundle, a named set of access, from a Slack channel or workspace. It needs two IDs: the Bundle target's (`btgt_...`, identifying the attachment) and the Bundle's (`capp_...`, passed as `bundle_id`). Looking up where the Bundle is attached supplies the target ID and reveals other attachments. The Claude Tag API is a beta for Claude Enterprise organizations only.

```python
client = anthropic.Anthropic()

deleted_target = client.beta.organization.claude_tag.bundles.targets.delete(
    "btgt_011CZkZpBv9yQd6wKhAr8MnU1CZkZwPd5fSj8tMxUr3ZcH",
    bundle_id="capp_011CZkZjLP1cWxj5EtMmdgbq",
)
```